**Q: Builds in our monorepo are slow. By the time one finishes and our Opus 5.6 agent sends its next request, the prompt cache has expired. What's the recommended fix?**

Use the 1-hour cache. That is the recommended pattern on the Claude API when the prompt cache expires while a Claude Opus 5.6 agent waits on long commands or tests.

The slow build itself is a separate issue with its own pattern. Claude Opus 5.6 can spend a long time running tests, builds, and scripts. For that, you can send a reminder as a system message asking it to make slow commands finish sooner. Send it when a command takes longer than 15 seconds, at most once per minute, and leave each reminder in the conversation history.